`client.messages.create()` in the Anthropic TypeScript SDK sends a request to Claude and resolves to a message. A basic call passes `max_tokens`, `messages` and `model`. The reply is in `message.content`, a list of blocks that each have a `type`, and blocks of type `"text"` hold their text in `block.text`.

```typescript
const client = new Anthropic();

const message = await client.messages.create({
  max_tokens: 1024,
  messages: [{ role: "user", content: "Hello, Claude" }],
  model: "claude-opus-5-6"
});

for (const block of message.content) {
  if (block.type === "text") {
    console.log(block.text);
  }
}
```